**Q: C#, streaming on. Fallback model runs, but the extra options on its entry do nothing. Workaround?**

There are two. With Claude's client-side fallback (beta SDK middleware that retries refused requests on models you list), the C# SDK reads just `model` and `speed` from a fallback entry when the request is streamed. Other settings on the entry are ignored. The TypeScript, Java and Ruby SDKs behave the same way.

- **Keep streaming:** move the value onto the request itself. The retry sends your original settings, so the value travels with it. It then applies to the first model's attempt as well.
- **Keep the entry as written:** turn off streaming for that request.